**Narrow or full approval of Microsoft 365 connector permissions**

An organization that wants to approve only the Microsoft permissions its tools need has an Owner start from Claude, using **Test permissions** on a Team or Enterprise plan. Approving everything Claude's Microsoft 365 connector requests is a task for a Global Administrator in Microsoft Entra, who has two equivalent routes. One is **Grant admin consent** on the app's **Permissions** page in the Entra admin center. The other is accepting at this link, after substituting the Directory (tenant) ID:

```text
https://login.microsoftonline.com/YOUR_TENANT_ID/adminconsent?client_id=07c030f6-5743-41b7-ba00-0a6e85f37c17
```

In both routes, the app involved is **M365 MCP Server for Claude**.